Thirty to 45 minutes is the length of the time-boxed agenda, and three to five is the number of plain-English, portfolio- or market-facing talking points, that an advisor gets in a client review prep doc. Anticipated client questions come with suggested framing, while personal topics sit under Relationship Signals. Claude is told not to assign owners or deadlines to drafted next steps; an unset one shows "— confirm in meeting". Anthropic's Claude for Financial Advisors plugin specifies all of this in its `/pre-meeting` skill.